**Manual test plan for the HTTP service behind a Claude support chatbot**

The system under test is an API wrapper: a simple HTTP service, built with a Python framework such as Flask or FastAPI, that sits between the chat page and the code that calls Claude. Such a service could take user input and return the Assistant response in its entirety. It could also offer Server-Sent Events (SSE), caching and context retention. The cases below cover the basic exchange, SSE and the customer's return to the page. Run only those that match what your service implements.

**Test 1: basic exchange.** Send one customer message. *Expected:* the complete Assistant response comes back.

**Test 2: real-time delivery.** With SSE enabled, ask a question that calls for a lengthy reply. SSE streams a response from the server to the client in real time. *Expected:* text reaches the client in several chunks, giving a smooth, interactive experience.

**Test 3: typing effect.** Watch the chat window during Test 2. *Expected:* each chunk is displayed on arrival, simulating real-time typing, with no wait for the final chunk.

**Test 4: saved response.** Ask a long question, navigate to another page, then return. *Expected:* the full response can be viewed, because the application saved it.

**Test 5: continuity.** After returning, send a message that refers to something said earlier, such as "the second option you listed." *Expected:* the conversation carries on, because the service maintained its context while the customer was away.